Paging by hand through a Claude API listing in Python raises two questions: where are the items on this page, and where is the cursor? The Anthropic Python SDK puts both on the page object returned by `list()`. The current page's items, and only those, are in `first_page.data`. The cursor is found in `first_page.last_id`. Treating the first attribute as the whole listing would miss later pages.

```python
first_page = client.messages.batches.list(limit=20)
items_on_page = first_page.data
cursor = first_page.last_id
```

The `client` variable is an `anthropic.Anthropic()` instance, and the listing is of Message Batches.